"Do you have a tire that fits my bike?" takes a cycling shop's Claude API agent nine model calls: look up the customer, fetch the bike, list tires five at a time, compare sizes, check stock. No single call is slow, but the sum is.

When the wait comes from many model calls in one agent loop, four levers apply. The application can prefetch what it already knows, here the signed-in customer and their registered bike. Tools can return more per call, so one page holds more tires. Steps such as the size comparison can move to ordinary code. Programmatic tool calling is the fourth option.

The first two carry costs of their own. A prefetch can delay the first visible output, and bigger pages add input tokens. The developer times each change beside the current setup, on the same tasks in the same run.